Loops and dynamic workflows serve different kinds of work, according to Boris Cherny, creator of Claude Code. On the Ramp episode of Office Hours he said loops are for repetitive work, while dynamic workflows are for dynamic work whose steps aren't exactly known ahead of time. He uses a loop to babysit his pull requests, fix the CI and rebase them automatically. For something like system optimization, where the next optimization isn't necessarily known, he uses dynamic workflows.